**Can the Activity Feed show a Claude Tag Bundle's new instructions?**

The wording of a Bundle's instructions never appears in the event for that change. What you get is a name, `system_prompt_addendum`, indicating that the instructions were the part edited. A repository edit is marked `github_installation_permissions` in the same way, and a plugin edit `plugin_ids`. All three names belong to the `updated_fields` list of `ccr_agent_proxy_profile_updated`, which is the Activity Feed's event for those Bundle changes. The feed records it only while your organization has the Compliance API on, and the Claude Tag API (beta) is available only to Claude Enterprise organizations.